**Part of our traffic goes through Microsoft Foundry and part through Google Cloud. Can both run Claude with thinking turned off, and what is the feature's ZDR status?**

Both can. Turning off thinking is stable on Microsoft Foundry and on Claude Models on Google Cloud, whether Anthropic managed or Google managed. It's also stable on the Claude API, Claude Platform on AWS, and Amazon Bedrock, including bedrock-runtime.

The feature is ZDR eligible, with one caveat: restrictions apply to Covered Models.

The per-model rule is identical on every one of these platforms. Claude Sonnet 5.5 takes the thinking type `between_tools`, Claude Haiku 5.5 and Claude Opus 5 take `disabled`, and all three need `high` effort or lower while thinking is off.